A technology reporter, Ines, is writing about AI agents that browse the web for people. Her editor asks whether website owners had any say before such an agent started visiting them.

For Claude Duet, Anthropic's agent that does work for a user through a computer and a cloud browser, some owners did. Anthropic says that before launch it contacted several large websites and gave them the option to prevent Claude Duet from visiting their sites. Some chose to.

Ines can cite "Claude Duet safety, privacy, and security", which Anthropic published on October 23, 2026, when Claude Duet launched in research preview, and updated on December 10, 2026. The post describes this outreach alongside the agent's self-identification: a distinct User-Agent header and published IP addresses, which let sites recognize it and decide how to treat it.